The Product Management plugin's listing in the Claude marketplace on claude.com recommends connecting outside tools to get "the richest experience." It names six kinds of tool: a project tracker, chat, a knowledge base, design tools, analytics, and user feedback platforms. The connections are made via MCP, which stands for Model Context Protocol.